**Sharing a labeled file with an outside account**

Sharing a file that has a blocked Microsoft Purview label with someone outside the organization's Microsoft Entra tenant doesn't carry Claude's block along with it. When the recipient connects to Claude using a personal Microsoft account or an account belonging to a different tenant, the labels on the organization's list aren't blocked for them. The account's tenant is what matters here, since sensitivity label blocking (in beta on Claude Enterprise plans) doesn't cover people outside the connected tenant.